**Is there an API call for removing a Claude project as part of compliance work? I can't work out which endpoint does it.**

Yes. Anthropic's Compliance API has a Delete project endpoint, and its purpose is deleting a Claude project for compliance purposes. You send an HTTP `DELETE` request to this path, with the project's ID in place of the placeholder:

```
DELETE /v1/compliance/apps/projects/{project_id}
```

One condition applies: the project can't have any chats attached to it. A request against a project that still has chats comes back with a 409 status. Be aware too that this is a hard delete, which takes the project's associated data along with the project itself.